`client.beta.sessions.events.stream(session.id)`, opened in a synchronous `with` block, is the core of the short Python example for custom tools in Claude Managed Agents. That loop reads each `agent.custom_tool_use` event and branches on its `evaluated_permission` value. Its limits are specific: it has no handling for a dropped stream or a process restart, and it halts when a tool raises an error or when sending an event fails. The longer async reference custom tool loop covers each of those cases.

```python
with client.beta.sessions.events.stream(session.id) as stream:
    for event in stream:
        match event.type:
            case "agent.custom_tool_use":
                match event.evaluated_permission:
                    case "allow":
                        ...  # run the tool, send the result
```